Sofia, a platform engineer using Claude Code with Amazon Bedrock, is annoyed by an error that gives two pieces of advice at once. `AWS authentication failed` tells her to refresh credentials and then adds `if credentials are current, check AWS permissions and model access`. She wants to know why it doesn't name one cause.

Amazon Bedrock uses a 403 for two different problems. One is an expired security token. The other is an authorization denial, such as an `AccessDeniedException` from a missing IAM permission. Claude Code can't tell those causes apart.

A credential refresh fixes an expired token and can't fix the other causes, so the message offers both routes. Sofia refreshes her AWS credentials first. If the 403 persists with current credentials, she confirms that her identity has the required IAM permissions and that the selected model is enabled for her account and region.